**Token cost of progressive discovery compared with upfront loading in MCP**

Progressive discovery, the Model Context Protocol (MCP) host pattern of loading tool definitions on demand, uses about 2,000 tokens in MCP's illustrative comparison. It reaches that figure by loading only what the task requires. In the same comparison, the upfront approach, which loads all tools at the start, consumes about 150,000 tokens on tool definitions alone. Both numbers are approximate and belong to that one illustration.